A fixed asset accountant is filling in a control table and reaches a column asking what each control is supposed to support about the financial statements. She remembers that there are six possibilities but can name only four.

The sox-testing skill, part of the Finance & Accounting plugin in Anthropic's anthropics/knowledge-work-plugins repository, calls these assertions and uses the mnemonic CEAVOP. Completeness means all transactions are recorded. Existence/Occurrence means transactions actually occurred. Accuracy means amounts are correctly recorded. Valuation means assets and liabilities are properly valued. Obligations/Rights means the entity has rights to assets and obligations for liabilities. Presentation/Disclosure means items are properly classified and disclosed.

Her check that every equipment purchase was recorded maps to Completeness, and her check that the company holds rights to the equipment maps to Obligations/Rights. Assertions go in the control matrix's Assertion column and on the workpaper line `Relevant Assertion(s): [CEAVOP]`.